**Catching agent traffic that bypasses the proxy variables**

Some programs that a Claude Code or Agent SDK agent runs connect directly even though `HTTP_PROXY` and `HTTPS_PROXY` are set. Their traffic has to be brought to the proxy by another route. That fixes delivery only: a TLS-terminating proxy must still decrypt and re-encrypt the requests, and the agent must still trust that proxy's CA certificate. Two options handle the delivery. You can intercept the network calls with proxychains, or you can set up iptables to send outbound traffic to a transparent proxy, which clients don't have to be configured to use.